**Q: Using the SDK's thread helper rather than my own loop. Do I have to write code to abandon a message thread after Claude refuses?**

No, the helper covers that. Message threads are a Messages API beta (header `message-threads-2026-08-12`) in which the server keeps the conversation and later requests send only new messages. The rule for a response with `stop_reason: "refusal"` is to not continue that thread, and to start a new one that leaves out or rephrases the turn that led to the refusal. The SDK's thread helper follows the rule itself and opens a new thread instead of continuing the refused one.

If you later replace the helper with direct `POST /v1/messages` calls, the job becomes yours: check `stop_reason`, skip the continue request, and send `"thread": {"type": "create"}` with the adjusted conversation.